**Q: I maintain the same agent in Python and TypeScript. Why does the Python version have an extra line after editing tool output, while the TypeScript one just moves on?**

The two Claude SDK tool runners (both in beta) commit an edited tool result to the conversation history in different ways.

Python expects you to hand it back explicitly. That call also tells the runner to skip appending the unedited original:

```python
runner.append_messages(message, tool_response)
```

TypeScript works by mutation. You change the object that `await runner.generateToolResponse()` returned, and the runner then appends the assistant message and that now-modified tool response on its own. No `pushMessages` call is needed there.

So the asymmetry in your code is correct: keep the `append_messages` line in Python, and leave the TypeScript loop without an equivalent.